# Troubleshooting: MCP caching when only one side supports `ttlMs`

These entries cover Model Context Protocol (MCP) clients and servers that differ in their support for `ttlMs`, the freshness lifetime in milliseconds defined by SEP-2549, "TTL for List Results" (Final, created 2026-04-09). The proposal records the accepted design, while the current MCP specification is authoritative.

**Symptom: an updated client treats every `tools/list` result from an older server as stale.**
Inspect the response. If it has no `ttlMs`, the client is behaving as the proposal recommends: a missing value SHOULD be read as `0`, which means immediately stale. The client then depends on its own caching heuristics or on notifications, just as clients did before SEP-2549. The rule exists for backward compatibility.

**Symptom: a team fears that its unmodified server is now broken.**
Existing servers that do not provide the field keep working unchanged. SEP-2549 does not modify or remove any existing field or behavior.

**Symptom: an updated server sends `ttlMs`, yet an older client's behavior is the same as before.**
A client that does not understand the field ignores it. The extra property is tolerated because the `Result` base type includes `[key: string]: unknown`, which permits additional properties. The client needs TTL support before it can use the value.

**Symptom: after a server dropped its `list_changed` notifications, clients notice new tools late.**
The TTL was designed to coexist with these server-push messages, not to replace them. Immediate invalidation comes from a notification such as `notifications/tools/list_changed`, and it is valuable on long-lived connections. The TTL suits stateless transports and reduces unnecessary polling. A server whose connected clients need to learn of changes at once can advertise `listChanged: true`, send the notification and also return `ttlMs`.